Turning a generic Claude plugin into one whose skills name your actual tools, with the matching connectors added and the whole thing packaged for saving, involves two steps before any rewriting. First, Claude searches connected tools like Slack, email, and Drive for clues about the team's systems. Next come questions that check those findings and close the gaps, and they vary with the plugin and the workspace, so it helps to treat the exchange as a conversation. This process is the customize session.